# Why the On-Call Kit Is Not Limited to CI

Anthropic's On-Call Kit (GitHub repository `anthropics/oncall-kit`) puts Claude in a team's incident channel, where it investigates alerts and posts a first-pass diagnosis for a human to act on. The kit is written for a CI/build-infrastructure on-call, but its README explains that CI is simply the worked example and that "nothing binds it there." A team that runs a different kind of on-call can adapt it.

The CI-specific material is most visible in the triage skill. A skill is a markdown instruction file that tells Claude how to do one job, and the triage skill pairs a `SKILL.md` router with one reference file per failure class, kept in `skills/triage/references/`. Those reference files belong to the adopting team and are meant to be replaced. The README illustrates the point with a payments on-call, whose directory would hold `card-declines.md` and `webhook-lag.md` where the CI version holds `test-failures.md` and `merge-queue.md`.

A team does not have to guess its classes in advance. The setup skill, `oncall-setup`, has a mining phase that discovers a team's own failure classes from that team's own incident history. The CI names that appear in the kit's templates are placeholders. They are not defaults, so a team outside CI has no reason to keep them.

For readers who want to see the process on something other than build infrastructure, the repository includes `examples/run1-webshop/`. It is a complete non-CI run, and it is fictional. It comes with the filled policy file and accounts for about 2 hours of total human time.